**If I turn on Code Mode in Claude Code, I can still see what tools are being called, correct?**

Correct. Code Mode is an experimental opt-in in which Claude writes JavaScript that makes several tool calls in one step, and those tool calls remain visible to you in Claude Code. You can also inspect the JavaScript itself: press Ctrl+O to show the code that Claude wrote. So there are two things to look at during a Code Mode session, the tool calls that you still see and the code behind them, which Ctrl+O brings up.